**Questions and answers on four tres-report-analyzer checklists**

`tres-report-analyzer` is a skill in the TRES Finance plugin for Claude Code, and its analysis playbook tells Claude what to report for each TRES export.

*Which checklist surfaces tax-loss harvesting candidates?*
Cost Basis Stack Per Wallet (`COST_BASIS_STACK_PER_ACCOUNT`) does, by ranking the top 5 lots by unrealized loss. The same analysis gives the top 5 by unrealized gain, the lot count, total cost basis, total unrealized gains, the oldest lots by Purchase Date, total impairment, and a breakdown by Cost Basis Method such as FIFO or LIFO.

*Where do assets that were fully withdrawn or sold show up?*
In Balance Trends (`BALANCE_TRENDS`), Claude looks for assets that went from positive to zero. It also finds new assets (previous = 0, current > 0), the five largest risers by Amount Change (T) or Fiat Value Change ($), and the five largest decliners. These checks come on top of the Asset Balances analysis.

*Can a price move be told apart from a change in holdings?*
The Balance Trends checklist calls for this. Claude compares Previous Fiat Value to the current figure and isolates price change from quantity change.

*What is reported about empty or unnamed wallets?*
Organization Wallets (`INTERNAL_ACCOUNTS`) covers both. Its other items are wallet totals by type, fiat value across all wallets, active versus inactive status, wallets per chain, and recent additions by Added Date.

*How are failed ERP syncs presented?*
For ERP Post-Sync (`POST_SYNC_JOURNAL`), Claude lists each failure with its error message and counts Sync Status as Synced, Failed or Pending. It gives the date range of synced entries and verifies that their total debits equal their total credits.